Between shifts, a café owner who sells through Square checks sales, staffing and stock, and she wishes something would tell her what to do next without taking decisions out of her hands. Square described work toward that in its testimonial in Anthropic's article "Building commerce agents with Claude." The company said it is building agentic tools that watch sales, labor and inventory and "come back with real next steps, not just an answer, while keeping sellers in control." Square framed much of what it builds as giving sellers time back, and called agents a big leap in its ability to do that. It also named the difficult part: "Trust is the hardest part of that work, and Claude helps us meet a high standard."